**`AUTH` in the Python upload server**

`AUTH` is a name that the developer defines for Anthropic's Python sample of an MCP server that receives files from Claude, run with `mcp` 2.3.0. It is an `AuthSettings` from the SDK. Its `issuer_url` is the URL of your authorization server, and its `resource_server_url` is your connector's address. Keep `AUTH` in the server together with `TOKEN_VERIFIER`, the object that checks tokens. Without them, a call with no token reaches your tool. The sample implements the experimental extension `io.modelcontextprotocol/files`.